**How Claude Code decides the window size for a provider's model ID**

Two deployments can pin models through the same `ANTHROPIC_DEFAULT_*_MODEL` variables and still get different context windows, because Claude Code first works out which model each ID stands for. An ID with the Anthropic API ID embedded in it is matched directly, which is the case for this Amazon Bedrock value:

```bash
export ANTHROPIC_DEFAULT_OPUS_MODEL='us.anthropic.claude-opus-4-8'
```

When the string gives no such clue, an administrator can still create the match by mapping the Anthropic model ID to the provider string in the `modelOverrides` setting.